A new hire on a mobile team has just installed the plugin his colleagues use to reach Jira and Confluence from Claude Code, and he isn't sure what comes next. The plugin is Atlassian Teamwork Graph CLI, and its listing gives one step after installation: run a slash command that connects the plugin and authenticates with an Atlassian account.

```
/twg-setup
```

He types that command in Claude Code and signs in with his Atlassian account. Authentication is handled via OAuth by a lightweight CLI that the plugin installs. Once connected, he can try a prompt from the listing, such as "What are my open Jira issues?" These steps apply to Claude Code in the terminal or desktop; browser users are pointed to the Atlassian Rovo MCP plugin.